**Method name for pulling down a generated file: Python, TypeScript, Ruby, terminal**

*My notebook is Python, my web app is TypeScript, and sometimes I just want the file from a shell prompt. How do I fetch what Claude's code execution tool produced?*

Python and TypeScript share one method name, and Ruby uses it as well: `client.files.download()`. From a terminal, the CLI command is:

```text
ant files download
```

Both are ways to perform the Files API request `GET /v1/files/{file_id}/content`, which retrieves a file that the code execution tool created. You don't have to rush the download. Such a file stays in the Files API until you delete it, whereas data inside the sandbox container is kept for up to 30 days.